**Code review: runner image for a Bedrock-backed self-hosted environment**

The change below configures a runner, the process that starts Claude Code cloud sessions in a self-hosted environment (public beta on Team and Enterprise plans). It needs corrections before merging.

```dockerfile
RUN claude mcp add --transport http internal http://mcp-gateway.svc.cluster.local:8080
```

```bash
export CLAUDE_CODE_USE_BEDROCK=1
export AWS_REGION=us-east-1
export ANTHROPIC_MODEL=opus
```

**Comment 1: missing scope.** Without a scope flag, `claude mcp add` uses local scope and writes under a per-directory key that the runner never seeds into sessions. The corrected line is:

```dockerfile
RUN claude mcp add --scope user --transport http internal http://mcp-gateway.svc.cluster.local:8080
```

**Comment 2: remove `ANTHROPIC_MODEL`.** The provider setup examples set it, but the runner removes it, along with `ANTHROPIC_DEFAULT_MODEL`, before sessions start. On Amazon Bedrock and Google Cloud's Agent Platform, Anthropic's control plane supplies each session's model, and Claude Code uses its provider default when none is supplied. If the goal is to fix which version `opus` means, set Bedrock's per-family pinning variables, which are passed through. They govern aliases only, not full model IDs.

**Comment 3: on your question about moving the server into `settings.json`.** That file doesn't hold MCP server definitions, and its schema has no top-level `mcpServers` field. In managed settings on the runner host, the key to use is `managedMcpServers`. It takes HTTP and SSE servers, leaves servers from other sources free to load, and needs Claude Code v2.1.259 or later.

**Comment 4: on tool search.** Put `ENABLE_TOOL_SEARCH` beside the other exports. Sessions inherit the runner's environment, so one setting controls MCP tool search for every session this runner spawns.